Giving Claude the option to run Python in an isolated Docker container takes a single entry in a request's tools list, with no implementation code from the developer. In the Claude Academy course Building with the Claude API, the Python argument looks like this:

```python
tools=[{"type": "code_execution_20250825", "name": "code_execution"}]
```

That entry, with type `code_execution_20250825` and name `code_execution`, is the predefined schema of the Anthropic API's code execution tool.